**Sonnet 4.6 vanished from `/model` in Claude Code. Is it gone for good?**

*I'm on Max and I liked working with 4.6. I can't find it in the picker anymore.*

You can still use it. On December 17, 2026, Anthropic removed Sonnet 4.6 from the model list for the Pro, Max, and Ultra plans. If you're on one of those plans and `/model` won't let you select it, name the model when you launch Claude Code:

```bash
claude --model claude-sonnet-4-6
```

That starts a session on Sonnet 4.6. Be aware that if Sonnet 4.6 is saved as the model in your user settings, Claude Code might change that saved value to the `sonnet` alias.